**Tax Season Organizer and the Square connector**

According to the `tax-season-organizer` skill in Anthropic's small-business plugin, Square holds no payments to external parties through its connector. Payouts go to the owner's own bank account, and contractor pay sits in Square Payroll, which the connector does not reach. For year-end 1099 prep, the skill tells Claude to name Square as a source with nothing to contribute instead of dropping it silently. It adds that the 1099-K note, for Square, applies to the business's own receipts.